**Q: My boss wants an AI agent strategy, and my instinct is to begin with one narrow problem before going wider. Is that in line with what Anthropic recommends for financial institutions?**

It is. Anthropic's financial services guide to building autonomous AI agents calls starting small the key, and it lays out a three-step order: choose one specific pain point, prove the value there, and expand after that. The guide bases this on what it says about the teams getting real results. Those teams, in its account, "aren't trying to transform everything overnight". They build confidence through targeted wins, so a wider rollout comes after a narrow project has shown its worth.